Why can't a due date simply be calculated from the filing date and a rulebook? A software engineer who is setting up court monitoring for his company's legal department puts that question to the lawyers. The README for the `docket-watcher` managed-agent template in Anthropic's anthropics/claude-for-legal repository gives the reasons. Court deadline rules vary by jurisdiction, court, judge and local rule, and they can be modified by a standing order or a case-specific case management order. Judges override defaults by individual order, and local rules change. The starting date is also uncertain, because the date the clerk actually docketed service may differ from the date the docket displays. For these reasons the engineer cannot treat the agent's arithmetic as final. A licensed attorney checks each computed deadline against the court's actual rules and any case-specific orders before it is docketed.